Meta Ads by Markifact, a Claude marketplace plugin for working with Facebook and Instagram ads, carries the developer tier Verified. The marketplace explains the tier this way: "Verified plugins come from developers whose identity Anthropic has verified." For this plugin the developer is Markifact, so the label says that Anthropic has verified Markifact's identity.